The file-count limit for Claude connector file transfers, which use the experimental `io.modelcontextprotocol/files` MCP extension, is 10 in each direction, with different consequences. For an upload, where a tool receives a user's files from Claude, one call can carry 10 files, and Claude Code sends up to 8. A call above the limit doesn't reach the MCP server. For a download, where a tool returns files to Claude, one result can list 10 files, and Claude omits any beyond that.